**Decision Guide: When Does the `memo` Skill Offer a Rule Statement?**

In the `memo` skill of Anthropic's legal-clinic plugin (anthropics/claude-for-legal), the Rule part of an IRAC memo (Issue, Rule, Application, Conclusion) counts as a research gap and not a conclusion. Its ordinary form is a `[RESEARCH NEEDED: ...]` block naming what the student must find and where to start. In the habitability example, that means the state's landlord-tenant statute first and then case law on heater or heat specifically, with `/research-start` suggested for a roadmap. Whether a student sees more depends on the following conditions, including the `pedagogy_posture` set by the supervisor.

**Is confidence in the general framework high?** If so, the skill may state it as a starting point, but it must label it unverified and attach a `[VERIFY: ...]` flag for the state's specific elements and remedies. Its sample framework says that most jurisdictions recognize an implied warranty of habitability, under which landlords must maintain conditions fit for human occupation, and that a breach may lead to rent withholding, repair-and-deduct, or rent abatement.

**Is the posture `guide`, the default?** Then the student receives the IRAC structure and research-gap list and is asked to draft each rule statement from research. Feedback follows. An offer to fill in the framework rule for a section comes only once the student has tried.

**Is the posture `teach`?** Then no framework or scaffold content is produced. The student frames issues, states rules from research and applies them, while the skill gives feedback and asks leading questions at sticking points. A model rule statement or application paragraph is shown only after two attempts, only for that section, and correct and incorrect work is tracked for the supervisor.